When it is not obvious how a pull request breaks existing users of the Anthropic Terraform provider, the reviewer shows it with a Terraform configuration. That configuration should be the smallest one that demonstrates the break, and it must be written against the base branch, the code that reviewers treat as already released. The instruction applies only to breaks that are not obvious, and it is part of REVIEW.md in the GitHub repository anthropics/terraform-provider-anthropic.